Over a working session, bash commands get discovered, code patterns get followed and environment quirks are encountered. Capturing such learnings when the session ends is a job for the CLAUDE.md Management plugin, a Claude marketplace plugin for maintaining CLAUDE.md project memory files. The part of the plugin that helps with this is a command:

```
/revise-claude-md
```